**I hit the thumbs up and thumbs down buttons in Claude all the time, and I've sent in a couple of bug reports too. Does Anthropic keep any of that, and for how long?**

Yes, it keeps it for 5 years. When a user of a Claude consumer plan (Free, Pro or Max) provides feedback to Anthropic, the company retains the data associated with that submission for 5 years. Submitting feedback through the thumbs up/down button counts, and so does sending a bug report. Those two are examples of feedback, so both your button ratings and your bug reports fall under the same 5-year retention period.